# Decision guide: where will the Zoom user click "Allow"?

When an app needs a Zoom user's approval, the OAuth flows guide in the partner-built Zoom plugin (from Anthropic's knowledge-work-plugins repository) offers two flows.

**Choose User Authorization OAuth for a SaaS app serving other Zoom users.** The guide calls this flow user-controlled, since people authorize access to their own accounts. Tokens are issued per user, so each person has an access token and a refresh token of their own. Refreshing works while the refresh token remains valid; its lifetime varies, and about 90 days is common.

Approval happens in the user's browser. The guide's Express example has an `/auth` route that creates `new URL('https://zoom.us/oauth/authorize')`, sets `response_type=code`, `client_id` (from `ZOOM_CLIENT_ID`), `redirect_uri` (from `ZOOM_REDIRECT_URL`) and a random `state`, then calls `res.redirect(authURL.toString())`.

**Choose the Device Authorization Flow when the device cannot host that experience.** It is intended for smart TVs, kiosks and IoT devices that lack a browser, and for devices with limited input capabilities. The grant type to use is `urn:ietf:params:oauth:grant-type:device_code`.

Approval here moves to a second device. The TV or kiosk displays a `user_code`, a code issued by Zoom for the person to type, and directs the user to zoom.us/activate. The user opens that page on a phone or computer, enters the code and clicks "Allow".

**Plan for credentials and lifetimes.** The Device Flow requires a Client ID and a Client Secret, while User OAuth also lists a redirect URI. A Device Flow access token lasts 1 hour. For its refresh token the guide says the lifetime varies, that about 90 days is common for some user-based flows, and that this should be treated as changeable behavior.